# Pull request review: a sandbox values file for self-hosted Claude Managed Agents 0.20.0

The deployment under review runs self-hosted Claude Managed Agents 0.16.0 on Kubernetes with the egress gateway, and its images are preloaded on the nodes. The pull request copies the sandbox values file (`cma-values.yaml`) forward for 0.20.0 with this content:

```yaml
release: 0.20.0
egress:
  mode: gateway
  gateway:
    resources:
      limits:
        memory: 512Mi
```

**Memory limit is too low.** For upgrades from 0.17.0 or earlier, `egress.gateway.resources.limits.memory` must be set to `1Gi` when the sandbox values file has a lower limit or when `--reuse-values` is passed. With less, the egress gateway can run out of memory and cut off the sandboxes.

**Pull policy is missing.** With preloaded images, an upgrade from 0.16.0 or earlier needs `image.pullPolicy` set to `IfNotPresent` in every sandbox values file, or sandboxes don't start.

```yaml
release: 0.20.0
image:
  pullPolicy: IfNotPresent
egress:
  mode: gateway
  gateway:
    resources:
      limits:
        memory: 1Gi
```

**Search the values for `egress.gateway.internalCIDRs`.** If the deployment sets it and is upgrading from 0.17.0 or earlier, delete the IPv6 entries, because the chart refuses them. Then confirm that the egress gateway reaches the Kubernetes API, DNS, and the server without that list.

**The cluster network needs a test that this file can't show.** When `egress.mode` is `closed` or `gateway`, an upgrade from 0.16.0 or earlier leaves sandboxes unable to start if they can reach the internet over IPv6 or reach node-level DNS, such as NodeLocal DNSCache. Run the startup checks and close any open route before approving.